Samir is building his first Model Context Protocol (MCP) server and has been stitching code together from blog posts that use different libraries. He wants one working sample, written with the SDK he actually uses, that shows tools, logging and notifications.

SEP-1730, the MCP SDK tiering proposal created on 2025-10-29, planned for such a sample. It asked each SDK's maintainers to build an Everything server, the example server that a Conformance Test Client runs against in the simplified conformance tests. The proposal intended that server to be checked into each SDK's own repository so that it would also serve as an example for server implementers.

Samir's first stop should therefore be his SDK's repository, where he can look for that server. The proposal stated an intent, so he needs to confirm that his SDK includes it. SEP-1730 is Final and does not reflect later changes.